Identifying a session and labelling the user in it take two runtime values in an iOS app that uses the Zoom Video SDK. According to the Video SDK iOS reference of the partner-built Zoom plugin for Claude, found in Anthropic's knowledge-work-plugins repository, the display name shown for the session is derived from the app identity or profile and stored in `VIDEO_SDK_USER_NAME`. The session/topic identifier has a different origin: the application workflow generates it, and it goes into `VIDEO_SDK_SESSION_NAME`.